Priya runs IT for an architecture firm that has deployed Claude Desktop on 3P. A new hire's laptop refuses to sign in and shows "The OS identity broker is unavailable." Priya's first instinct is to edit the firm's Microsoft Entra ID app registration.

This message points at the laptop instead. The OS identity broker is the operating system's built-in Microsoft sign-in component, which Claude Desktop on 3P can use in place of a browser or device code. The error appears when the device does not meet the broker's device preparation requirements.

Priya's next check depends on the platform. On a Mac, she confirms that Intune Company Portal is installed and that the Enterprise SSO configuration profile is deployed. On a Windows machine, she confirms that the device is Entra joined or registered.